**How the Claude for Manufacturing `onboarding` skill handles a rate typed unprompted**

The `onboarding` skill in the Claude for Manufacturing plugin treats a rate typed into chat unprompted as an answer to Step 10, the commercial rates step. It goes into the approval draft and is written only on a yes. The exception is a rate already set in the environment through an `MFG_*` variable. In that case Claude is told not to store the typed value or repeat it anywhere, and to say by name that the rate is set in the environment, that the environment wins, and that the variable is where it changes.